While filling in a model comparison spreadsheet for a bug-triage product, a developer adds three Claude Mythos rows and assumes any account can use them. That assumption is wrong: Claude Mythos 5.2, Claude Mythos 5.1 and Claude Mythos 5 are limited availability on Claude Platform. Only organizations verified through Anthropic's verification programs, such as the Cyber Verification Program, can use them. The way to request access is to apply to the program that covers the use case.

For the spreadsheet, all three have a 1M-token context window and 128K tokens of max output. Claude Mythos 5.2 has a base price of $8 per million input tokens (MTok) and $40 per million output tokens. Claude Mythos 5.1 and Claude Mythos 5 each cost $10 input and $50 output per MTok. Each row needs an "access required" note.